Entering data within 3-5 business days of a visit and answering queries within 5 business days are example deadlines, offered beside `[X]` placeholders in a protocol template. The same template has Claude specify which electronic case report form (eCRF) system is used, suggesting "Medidata Rave" or "REDCap" and allowing "TBD". Access is role-based and happens via secure web browser. The template is Section 10.9, Data Handling and Record Keeping, of Anthropic's clinical-trial-protocol skill in the GitHub repository anthropics/healthcare.